The iOS WKWebView lifecycle in the virtual-agent skill of the Zoom plugin for Claude fixes the order of handler registration and navigation. Step three reads "Register message handlers before navigation." Only after that does step four push or present the webview controller with the campaign URL. The handlers are therefore already registered by the time the webview controller appears.